**`data` and `actor.email_address`: new Enterprise Analytics keys**

`data` is where the Claude Enterprise Analytics API returns activity summaries in API version `2026-10-21`; the key was `summaries` before. `actor.email_address` is where per-user usage reports and per-user cost reports give the user's email, replacing `actor.email`. Responses under this version include only the new names, so parsers have to switch to them as part of the upgrade.